**Why some Enterprise members lack cloud sessions**

*I turned on Cowork in the cloud last week. Most people have it, but a handful say they don't. It's supposed to be on for everybody, isn't it?*

Look at those members' roles. On an Enterprise plan where Chat and Cowork are separate options, turning on **Cowork in the cloud** (the switch for sessions that run on Anthropic's infrastructure) enables it for every member with the User, Admin, Owner, or Primary Owner role.

Members whose role is set to **Custom** aren't included automatically. They get it only if one of their custom roles includes the Cowork in the cloud capability. To give them access, make sure that at least one of their custom roles has that capability.